**We already screen prompts automatically in our Claude API product. Is there anything beyond that, or have we hit the top of Anthropic's suggestions?**

One tier remains. Anthropic's comprehensive safeguard for Claude API deployments is an internal human review system. It flags the prompts that were marked as harmful, whether the marking came from Claude being used for content moderation or from a moderation API.

The aim is intervention: with flagged prompts under human review, you can restrict or remove users who have high violation rates. Your automated screening corresponds to the advanced tier, and it supplies the harmful markings that the human review system works from.